**Do strict tools follow the same retention rule as JSON outputs?**

*Curious about the mechanics. I only use `strict: true` on tools, no JSON output format. Under zero data retention, is anything from those requests kept?*

Strict tool use falls under the same rule as Claude structured outputs, because both run through the same grammar pipeline. Under zero data retention (ZDR), your prompts and Claude's outputs are not stored. The one thing that is cached is the JSON schema, for up to 24 hours since its last use. That window counts from the most recent use, not from the first.

The feature's ZDR eligibility is qualified rather than unconditional, and restrictions apply to Covered Models.